**Planning callbacks for several environments**

A team with production, staging, and laptop builds of one app has ten slots for callback addresses, since Claude Platform OAuth (beta) caps registrations at 10 per app. Production and staging addresses need HTTPS. A developer's machine can use plain HTTP, but only when the host is `localhost`, `127.0.0.1`, or `[::1]`. No address may carry a fragment, so a route such as `https://app.example.com/#/callback` is out. These registered callback addresses are called redirect URIs.